# Shell commands in Claude Code 2.1.327

Claude Code runs shell commands through a Bash tool and a PowerShell tool. Version 2.1.327, released November 17, 2026, changed three things about how those shells start and how Claude is told to use them.

**The first Bash command.** A shell reads its start-up files before it runs anything else. To make a session's first Bash command faster, 2.1.327 allowed those files to run before the command is approved. They may therefore run even when the command itself ends up refused. A user who wants no such head start sets an environment variable:

```bash
export CLAUDE_CODE_DISABLE_SHELL_HEAD_START=1
claude
```

**Finding PowerShell on Windows.** On a Windows machine that has no Git Bash and no `pwsh` on PATH, 2.1.327 shortened start-up by checking PowerShell's standard install locations at once. The change altered which executable is picked: the `powershell.exe` in System32 wins, even when another `powershell.exe` appears earlier on PATH. Anyone on such a machine who had relied on PATH order to select a different copy should expect the System32 one from this version on.

**Commits and secrets.** The same release improved commits on newer models and in PowerShell. In those cases Claude Code began telling Claude not to commit files that likely contain secrets. The improvement took the form of an instruction given to Claude.

Running `claude --version` shows which version is installed, and so whether these behaviors apply.